**`merge_worktree.md`: a Claude Code command for merging worktrees**

`merge_worktree.md`, saved in `.claude/commands`, is an example of a Claude Code custom command that automates merging a Git worktree, a separate project copy with its own branch. `$ARGUMENTS` is replaced by the name passed to the command.

```text
Merge the $ARGUMENTS worktree in .trees/$ARGUMENTS
1. Change into the worktree directory
2. Examine the latest commit
3. Change back to the root directory
4. Merge the worktree branch
5. Handle any merge conflicts, using "git status" to list them
```

Run it when the feature in that worktree is complete.